**Q: I get the general idea of Claude Code mods, but I learn better from something concrete. Has Anthropic shown what one looks like in use?**

Anthropic's changelog announcement of mods includes an illustration of one. The example is a Claude Code mod that holds `git push` and raises a "Push guard" question in the terminal. Mods in general are small TypeScript functions that hook into what Claude Code does and run before it, after it, or instead of it. Holding a push is in line with the abilities Anthropic lists for mods, which include blocking or retrying a tool call and adding buttons and panes to the terminal or the desktop app.